**I'm new to the computer-use-best-practices demo. Am I right that I can switch screenshot pruning off completely?**

Yes. In this quickstart from Anthropic's claude-quickstarts repository, the setting `cfg.image_prune_strategy` controls how old screenshots are removed from the history, and `"none"` disables pruning entirely, so every screenshot is kept.

There are two other values. The default, `"interval"`, changes which images are dropped only periodically, so the request prefix stays stable and prompt caching keeps working. The third, `"simple"`, keeps just the last N images. The README calls that behaviour cache-hostile, because the prefix changes each turn once N is exceeded, and offers `"simple"` as a way to see it for comparison.